# Briefing: how connected tools change the middle steps of month-end-prep

Anthropic's Small Business plugin (GitHub repository anthropics/knowledge-work-plugins) contains month-end-prep, a skill that reconciles a business's books for one month. Its duplicate, receipt and payroll checks vary with the tools that are connected.

**The ledger determines the duplicate scan.** In QuickBooks, Claude groups split rows by transaction id and then scans the transaction list. Bank lines are the wrong place to look in Xero, where a bill keyed twice leaves two unpaid documents and no bank line. Claude instead compares bills and invoices for the same contact and total within 5 days, either both unpaid or one paid inside that window. Zoho Books is handled at the document level too, through invoices and expenses.

**The ledger also determines the attachment field.** Claude checks the ledger before anything else in the receipts step, since an attachment counts as a receipt on file. The fields are `AttachmentCount` (QuickBooks), `has_attachment` (Zoho Books invoices and expenses) and `has_attachments` (Xero, present only with `include_line_items=true`).

**The Desktop connector determines how receipts are found.** With it, Claude asks for the folder path (default `~/Documents/Receipts`) and scans for the target month. Without it, the step is not silently dropped, and Claude asks the user which expenses have receipts.

**A payroll connector determines whether Step 5a runs.** The payroll cross-check needs Gusto or QuickBooks Payroll, which rank as peers. If neither is connected, Claude skips the step and tells the owner that the exported close packet has no payroll column. QuickBooks Payroll has a limit worth knowing: `qbo_payroll_get_company_last_payroll_run` supplies the latest run, and earlier runs in the month come from the payroll summary export. The skill notes that this should be confirmed before the first close.